**An upload that stops cold**

Devon, a support engineer, has ticket-triage instructions that run without trouble in Claude Code. When he tries to upload the same `SKILL.md` to claude.ai, he is refused with this message:

```
Unexpected key(s) in SKILL.md frontmatter: argument-hint. Allowed properties are: allowed-tools, compatibility, description, license, metadata, name
```

The cause is one line in the skill's frontmatter, the settings header at the top of the file. `argument-hint` gives an autocomplete hint in Claude Code, but it isn't part of the Agent Skills spec. For claude.ai uploads, the Skills API and packaging with `package_skill.py`, a field that the spec doesn't allow produces a hard error and is never silently ignored.

Devon deletes the `argument-hint` line, checks that every remaining key appears in the allowed list from the message, and uploads again.